Auto mode in Claude Code can deny a tool call even though its safety check produced no verdict, and there are two reasons this happens. Either the check doesn't run for the session at all, reported as `"no_check_in_session"`, or the check gave no verdict on that one call, reported as `"no_verdict"`. A TypeScript Agent SDK application on v0.3.337 or later reads the reason from the optional `auto_mode_unchecked` field of the `SDKPermissionDenial` entry.

```typescript
// denial is an SDKPermissionDenial
if (denial.auto_mode_unchecked === "no_verdict") {
  console.log(`${denial.tool_name}: the safety check gave no verdict`);
}
```